Customers of a website-accessibility auditor watch an activity feed while an agent works through hundreds of pages. Back on Claude Opus 4.5, the developer kept that feed moving with a counter that demanded a status message after every three tool calls. The product is now moving to Claude Opus 5.6.

The counter can be retired. Claude Opus 5.6 writes its own progress updates during long agentic tasks, meaning multi-step jobs in which the model keeps calling tools. For code migrating from Claude Opus 4.6, 4.5 or 4.1 that forces status messages on a schedule, the recommended approach is to prompt for progress updates instead.

In practice, the developer removes the fixed-interval logic and describes the wanted updates in the prompt, for example asking the model to say which part of the site it has finished checking.